**Is there a separate endpoint for approvals in Claude Managed Agents, or do I write them into the stream somehow? I'm on the TypeScript SDK.**

Neither. Messages and approvals both go out through `client.beta.sessions.events.send`, and the event's `type` tells them apart: `user.message` for text, `user.tool_confirmation` for allowing or denying a paused tool call. Agent and status events come in through `client.beta.sessions.events.stream`.

```typescript
const stream = await client.beta.sessions.events.stream(session.id);
await client.beta.sessions.events.send(session.id, {
  events: [{ type: "user.message", content: [{ type: "text", text: "Review the auth module" }] }],
});
// later, for a paused tool event:
await client.beta.sessions.events.send(session.id, {
  events: [{ type: "user.tool_confirmation", tool_use_id: event.id, result: "deny" }],
});
```

Order matters in the first two calls. A stream delivers only events that occur after it opens, so open it before sending the message.